The sector-overview skill belongs to the market-researcher agent plugin in anthropics/financial-services, Anthropic's GitHub repository of reference agents, skills and data connectors for financial-services work. It creates comprehensive industry and sector landscape reports that cover market dynamics, competitive positioning, key players and thematic trends. Its description names four uses: client requests, sector initiations, thematic research pieces and internal knowledge building. Like other output from the repository, the reports are draft analyst work for review by a qualified professional.